**Filling a seat-planning spreadsheet past the first batch**

Before budget season, a museum's developer wants every user and group in one spreadsheet. Her plan is to note the last person's ID and ask for whoever follows.

That approach does not fit the Claude Compliance API's endpoints for organizations, users, roles, role permissions, groups, group members, projects, and project attachments. They page with an opaque `page` token rather than `after_id` and `before_id`. Send the previous response's `next_page` back unchanged, and finish when `has_more` is `false`. In Python, with her own `fetch` and `write_rows` helpers:

```python
params = {}
while True:
    body = fetch(params)
    write_rows(body)
    if not body["has_more"]:
        break
    params["page"] = body["next_page"]
```

A malformed token produces a 400 `invalid_request_error`. Its message is specific to each endpoint, so error handling should rely on the status code and `error.type`.